**Q: Am I right that the example plugins in Anthropic's create-cowork-plugin skill all use the same skeleton, whatever their complexity?**

That's correct. The skill's `example-plugins.md`, in the knowledge-work-plugins repository, shows three sample plugins: `meeting-notes`, `code-quality` and `engineering-workflow`. All of them have these parts in common:

- a manifest file at `.claude-plugin/plugin.json`
- each skill in its own folder, as `skills/<skill-name>/SKILL.md`
- a `README.md` at the plugin root

The `meeting-notes` example consists of that base layout alone:

```
meeting-notes/
├── .claude-plugin/
│   └── plugin.json
├── skills/
│   └── meeting-notes/
│       └── SKILL.md
└── README.md
```

The two larger examples build on it. `code-quality` adds more skills and a `.mcp.json` file, and `engineering-workflow` further adds `agents/`, `hooks/` and `CONNECTORS.md`.